Some organizations want Anthropic to ask them before a request goes ahead, so that their own code makes the allow or deny decision. Doing this means running an HTTPS service that accepts a signed `POST` for every governed request, finds the conversation transcript in it, and returns a verdict. The service is known as an AI security server, and the feature that calls it is Inference hooks, which no organization outside Claude Enterprise can use.